Volunteers log bird sightings for a conservation app, one spreadsheet per reserve. The developer attaches them to an agent session without saying where they should go, and each one turns up named after a long ID. She would like folders per region, and wonders whether a setup command must create them first.

No setup command is needed. In Claude Managed Agents (beta), a file resource accepts an optional `mount_path`. Leaving it out puts the file at `/mnt/session/uploads/<file_id>`, which explains the ID-style names. When it is set, it should be absolute, and parent directories are created automatically:

```ts
resources: [
  { type: "file", file_id: file.id, mount_path: "/north/marsh.csv" }
]
```

That TypeScript entry, passed to `client.beta.sessions.create`, places the spreadsheet at `/mnt/session/uploads/north/marsh.csv`, because the path is rooted under the uploads directory. Prompts should use that full path. Self-hosted sandboxes mount files differently.